**Choosing limits for short agent tasks**

An agent on the Claude API whose tasks end quickly after a few calls gives the model little room to ration its work. That was the situation in the Latency Optimization guide from the Claude Cookbook, dated November 2, 2026, where no task on Opus 5.5, Sonnet 5.5 or Haiku 5.5 exceeded 8 calls. Its agent retained three hard stops (a timeout, a turn cap and `max_tokens`) plus a message warning the model that its next call was its last. The two pacing signals it left out were the task budget and the elapsed-time clock.